Scraping the internet or CCTV to build facial image databases, predictive policing that rests only on personality traits, and public-authority social scoring that leads to detrimental treatment all appear on one checklist of EU AI Act Article 5 prohibitions. So do two ways of materially distorting behavior: subliminal or deceptive techniques, and exploiting vulnerabilities of age, disability or socio-economic status. The checklist belongs to the ai-governance-legal plugin's `/ai-inventory` skill, which treats its wording as a summary, not the definitive law, and asks that it be verified against the current Act.